A sign-printing service lets customers ask an agent for shop-window wording, and its "Send to printer" button grabs whatever text has appeared in the chat so far. One banner came out missing its last line.

The on-screen text was built from `event_delta` events, part of the event deltas beta in Claude Managed Agents (header `managed-agents-2026-04-01`). These previews are best effort: the server might shed deltas under load, so accumulated text must never be treated as final. The authoritative record is the buffered `agent.message`, emitted after the model request completes, and it arrives whole even when deltas were shed.

With the Python SDK, deltas go to the display and the order text comes from the buffered event:

```python
for event in stream:
    match event.type:
        case "event_delta":
            print(event.delta.content.text, end="")
        case "agent.message":
            final_text = "".join(
                block.text for block in event.content if block.type == "text"
            )
```

The button should become active only once `final_text` exists.